Survey files at a geology consultancy arrive in an unusual map format, and the agent that converts them has to install a parsing library before it can do anything else. The developer wants a tightly scoped sandbox and wonders whether installing software means opening the whole network.

It does not. A Claude Managed Agents environment, the sandbox in which the agent's tools run, can keep `limited` networking, which allows only what the job needs. When the job installs packages, the environment adds this setting:

```yaml
allow_package_managers: true
```

That flag is what a package-installing job needs under `limited`. An agent that installs nothing has no reason to set it. Switching to `unrestricted` is unnecessary here, since that choice is reserved for agents that must reach hosts that can't be listed in advance.